### From a downloaded Google key file to a Claude Tag credential ID

*I've got `service-account-key.json` on disk and a Bundle ID. What's the shortest Python that registers the key and tells me the new credential's ID?*

With Anthropic's Python SDK, read the file into a string and call `create` on the Bundle's credentials:

```python
from pathlib import Path
import anthropic

client = anthropic.Anthropic()

credential = client.beta.organization.claude_tag.bundles.credentials.create(
    "capp_011CZkZjLP1cWxj5EtMmdgbq",
    display_name="Cloud Storage reports",
    allowed_hosts=["storage.googleapis.com"],
    auth={
        "type": "gcp_service_account_key",
        "key": Path("service-account-key.json").read_text(),
        "scope": "https://www.googleapis.com/auth/devstorage.read_only",
    },
)

print(credential.id)
```

Swap in your own Bundle ID for the first argument, which is positional. The remaining arguments are keywords. The call returns the credential, and `credential.id` holds its ID. The method sits under `client.beta`: the Claude Tag API is in beta, needs an Enterprise Admin API key, and is open to Claude Enterprise organizations only.